**I'd like to reproduce Anthropic's comparison of context editing and compaction. What thresholds did they use, and were they identical for short and long jobs?**

They differed by job. The comparison ran on Claude Sonnet 5 with a 20-issue triage job and a long variant of it.

For context editing, the 20-issue job cleared at least 2,000 tokens once the prompt went past 20,000 tokens. The long job cleared at least 40,000 tokens once the prompt exceeded 50,000. Both kept the three most recent tool uses.

Compaction was triggered at 50,000 input tokens on the 20-issue job and at 80,000 input tokens on the long job.

Prompt caching and input trimming (image resizing and tool search) were on throughout, only one lever was added at a time, and each setting ran three times.